`/etc/claude-desktop/managed-settings.json` carries Claude Desktop's managed configuration on Linux, and Claude can reject it, for example because of its ownership, its permissions, or invalid JSON. A rejected file is not read in part: Claude reads none of its keys, so nothing migrates from the cloud provider to Claude Enterprise, and no error appears on screen. To diagnose the problem, search `main.log` in `~/.config/Claude/logs/` for `managed-settings.json`.